**Secure URLs and permission scoping in the mcp-integration skill**

The mcp-integration skill of the plugin-dev plugin gives security practices for Model Context Protocol (MCP) servers in Claude Code plugins. Server URLs should always use secure connections, HTTPS or WSS, so `"url": "https://mcp.example.com/sse"` is correct and the `http://` form is not. Only the necessary tools should be pre-allowed, each by full name:

```markdown
allowed-tools: [
  "mcp__plugin_api_server__read_data",
  "mcp__plugin_api_server__create_item"
]
```

The wildcard `mcp__plugin_api_server__*` is shown as the form to avoid.